**Fixing a failed targeted send in the Zoom Video SDK on Linux**

After a participant disconnects from a Zoom Video SDK session, a pointer held to that user may be stale, and a command-channel message addressed through it can fail. For this case the Linux command-channel notes in the Zoom plugin (anthropics/knowledge-work-plugins) advise switching to a broadcast, the more reliable option in their assessment. A broadcast goes to all participants and uses no user pointer. The notes file this issue under "Targeted Send Fails".

```cpp
cmdChannel->sendCommand(nullptr, msg.c_str());
```